**Region scope** is a setting you configure when creating a Claude deployment in Microsoft Foundry. It has two values, **Global** and **Data Zone**. **Data Zone** can be selected when the deployment is hosted on Azure, meaning inference runs on Azure infrastructure. Selecting it creates a US Data Zone Standard deployment, a deployment type that keeps inference within the United States.